The N in `keep: {type: "thinking_turns", value: N}` is a count of assistant turns for the `clear_thinking_20251015` strategy, which clears earlier thinking blocks in the Claude API's beta context editing (header `context-management-2025-06-27`). The turn currently in progress is included, and so are turns that contain no thinking blocks. Turn boundaries depend on user messages: one made up solely of `tool_result` blocks extends the current turn, and any other kind begins a new one.